# Retiring an MCP Tunnel in the Claude API

The Claude Tunnels API manages MCP tunnels, and its Archive Tunnel endpoint is the call that takes one out of service. A client sends `POST /v1/tunnels/{tunnel_id}/archive`, and the tunnel named in the path becomes archived. The Tunnels API is in research preview and needs the beta header `anthropic-beta: mcp-tunnels-2026-06-22`.

Archival is a one-way operation. Three consequences follow from a single request, and none of them can be reversed.

**Certificates.** Each certificate on the tunnel that has not yet been archived gets archived as part of the same operation. No separate call per certificate is needed.

**Hostname.** The tunnel's hostname is retired. It is never allocated again, so no later tunnel will receive that name.

**Token.** The tunnel token is invalidated, so any copy of it that a team has stored is no longer valid.

Consider a tunnel that holds three certificates, one of which was archived earlier. After the Archive Tunnel request succeeds, the remaining two are archived as well, the hostname is permanently out of circulation, and the token is invalid.

Although the first call has lasting effects, a second one has none. Sending the same request for a tunnel that is already archived alters nothing, and the API simply returns the tunnel. The operation is therefore permanent on first use and harmless to repeat.